Trying Claude Skills for the first time does not mean writing one, because pre-built skills are ready to add. Each skill is a saved way of doing a task that Claude can load when it is relevant, provided Code execution and file creation is enabled. A new user finds the pre-built ones by opening Customize, then Skills, and choosing from Discover.